**Q: Procurement wants to know where Claude's file upload feature is available and how mature it is. What do I tell them?**

The feature is the Files API, which lets you upload a file once and reference it by its `file_id` in later requests. Its status is stable, and it is stable on each of these four platforms:

- Claude API
- Claude Platform on AWS
- Claude Models on Google Cloud (Anthropic managed)
- Microsoft Foundry (hosted on Anthropic)

One platform difference is worth passing along. Files are isolated by workspace, and on Claude Platform on AWS and Claude Models on Google Cloud (Anthropic managed), the cloud provider's IAM controls access to workspaces.